Summaries of bus timetables work fine in a transit app that gives Claude a web address for each PDF. The moment the developer reuses that request to check its size first, an `invalid_request_error` comes back.

The Claude token counting endpoint, `messages/count_tokens`, is stricter here than the Messages API. It does not support `document` blocks whose source type is `url` or `file`, even though the Messages API accepts both. A PDF has to be sent as base64, meaning its bytes are encoded as text inside the request.

The app should download the timetable, encode it, and build a `document` block whose `source` has `type` set to `"base64"`, `media_type` set to `"application/pdf"` and the encoded string in `data`. Base64 PDFs must meet the same PDF requirements as in the Messages API.